May an application display the Claude logo and the word "Claude" on its button, and in what way? The answer depends on which Claude Platform OAuth (beta) button is involved. For a button that reads "Link your Claude organization", the developer consults the Linked Billing Beta Terms (https://www.anthropic.com/legal/linked-billing-terms). For a button such as "Sign in with Claude" or "Link your Claude identity", the governing text is the Linked Identity Terms (https://www.anthropic.com/legal/linked-identity-terms). An application that shows both buttons has both sets of terms to read.